`params` is the object that holds the Messages API parameters of one request in Claude's Message Batches API. It sits beside `custom_id`, the request's identifier, in each entry of the `requests` array passed to `client.messages.batches.create()` in the TypeScript SDK. Since every entry has a `params` of its own, `model`, `max_tokens` and `messages` are specified request by request.

```typescript
{
  custom_id: "request-2",
  params: {
    model: "claude-opus-5-6",
    max_tokens: 16000,
    messages: [
      { role: "user", content: "Explain quantum computing basics" },
    ],
  },
}
```